# Questions and answers: an Edit triggers a buffer error in the Python Agent SDK

**My agent edited a text file far smaller than 1 MB. Why did it fail with `CLIJSONDecodeError`?**
The limit applies to a message from Claude Code and not to the file. Messages from the Edit and Write tools can reach it on a file well under 1 MB, depending on how much of the file changes.

**What exactly is the limit?**
It is the `max_buffer_size` option, 1,048,576 characters by default. The error prints the number as "1048576 bytes", although characters are what is counted.

**Which value should I set?**
This one is enough for a screenshot and for a Read of a whole PDF up to Read's 20 MB limit:

```python
options = ClaudeAgentOptions(max_buffer_size=64 * 1024 * 1024)
```

An Edit of a very large file may still trigger the error. Increase the value further if it does.

**Was my edit undone?**
No. Changes that tools already made stay in place, and the call whose message was too long may have made one.

**Can I continue the same session?**
Yes. If a `ClaudeSDKClient` is still open, call `disconnect()` first, since Claude Code keeps running after the error and can make more changes. Then start a fresh `query()` or `ClaudeSDKClient` that uses the larger `max_buffer_size`, with `resume` set to the session ID. The init `SystemMessage` provides that ID as `data["session_id"]`.